`content_block_start` and `content_block_stop` are the only events that make up a `fallback` block in a Claude API stream; no deltas come between them. The block belongs to server-side fallback, the beta that retries a refusal on another model, and the retry runs on the same stream without withdrawing anything already delivered. When the refusal precedes all output, the first event is held until the fallback attempt starts, `message_start` names the fallback model, and the `fallback` block arrives before the answer.